**Q: I'm rewriting the Claude Platform MCP tunnel compose file in our house style. Which lockdown settings should I carry over?**

The reference `docker-compose.yaml` repeats the same block on all three tunnel stack services, `setup`, `cloudflared` and `mcp-proxy`:

```yaml
user: "65532:65532"
read_only: true
security_opt:
  - no-new-privileges:true
cap_drop:
  - ALL
```

In order, those lines run the container as a non-root user, make its filesystem read-only, disable privilege escalation, and drop every Linux capability. The file also pins each of these images by SHA-256 digest, so the references end in `@sha256:` followed by the digest. Preserve both the block and the pinning to match the reference. Adapting the deployment to your organization's security requirements remains your job. MCP tunnels on Claude Platform are in research preview.